`_state.json` is an on-disk input read by the built-in adapter in Claude Platform's hillclimb eval reporting, and its `metrics` field is not mandatory. When the field is missing, `adapter.load()` collects the union of the `grade` keys and infers the metrics from it. The hillclimb v2 schema does mark `metrics` as required, but that schema describes what the adapter produces (`state.json`, without the underscore), not what the adapter requires as input.